Is the Python interpreter on a build machine or server recent enough for the Anthropic Python SDK after an upgrade from 0.x to 1.x? The question matters because the minimum Python version changes with 1.x. To answer it, look up the new minimum in the SDK's major-version upgrade guide, which is `MIGRATION.md` in the `anthropics/anthropic-sdk-python` GitHub repository, at `https://github.com/anthropics/anthropic-sdk-python/blob/main/MIGRATION.md`.